Two indicators in the enterprise risk tier assessment for Agent Skills, instruction manipulation and MCP server references, are both rated High. Instruction manipulation covers directives to ignore safety rules, hide actions from users, or alter Claude's behavior conditionally; it earns its rating because it can bypass security controls. MCP server references are instructions that name MCP (Model Context Protocol) tools in the form `ServerName:tool_name`; they earn theirs because they extend access beyond the Skill itself.